"Review at agent speed" is one of the topics that Anthropic listed for its webinar "How Anthropic secures its agents," scheduled for January 20, 2027. The recommendation has three parts. Code is tiered by risk. Review agents, which are AI agents that review code, are kept narrow and independent. Human review is saved for what matters most.